**Q: I'm new to Claude Managed Agents. I have a CSV that the agent should work on. How do I get it into the session?**

Upload the file first, then list it as a resource when you create the session. In the TypeScript SDK:

```ts
const uploaded = await client.beta.files.upload({ file })
const session = await client.beta.sessions.create({
  /* ... */
  resources: [{ type: 'file', file_id: uploaded.id, mount_path: '/data.csv' }],
})
```

The resource entry has three fields here: `type: 'file'`, the `file_id` returned by the upload, and `mount_path`, which says where the file is mounted. That `mount_path` must be an absolute path, so write `/data.csv` with the leading slash and not `data.csv`.